A household drift analysis reports performance net of fees, while some reads from the analytics platform carry that platform's own assumption about the advisory fee. If such a read is included, the document has to spell out the assumption and explain how it differs from the net-of-fees performance; if none is included, nothing is written. The line that does this is labelled "Fee basis" in the portfolio-rebalance-review skill's drift-analysis template, from the Claude for Financial Advisors plugin by Anthropic.